**Per-request telemetry for preserved thinking**

Preserved-thinking telemetry records, for each Claude API request, enough to trace thinking blocks invalidated by history edits on models such as Claude Fable 5.1 and Opus 5.5+. The log should hold:

- the conversation id and turn index;
- the number of thinking blocks replayed in the request;
- every `input_transformations` entry, the response's per-block report;
- the unpublished `anthropic-thinking-prefix-mismatch` header, if present;
- the HTTP status and, on a 400, the error text;
- the request id.

The Python probe `drop_block_probe.py` records all of these, and production logging should too.